Some preferences should follow you into every project you open with Claude Code without affecting teammates, for instance how you like code styled or which tooling shortcuts you rely on. Write them in `~/.claude/CLAUDE.md`. If you have set `CLAUDE_CONFIG_DIR`, the location is `CLAUDE.md` inside that directory. Claude Code calls this personal, all-projects scope user instructions.